**A running total for a long job**

The operations lead at a small analytics firm wants a figure on the team dashboard showing how much a long Claude Managed Agents (beta) session has consumed so far. A developer's first attempt adds up every usage report it sees, and the number climbs far too quickly.

The right input is the session usage event, `BetaManagedAgentsSessionUsageEvent`, delivered on the session event stream at `GET /v1/sessions/{session_id}/events/stream`. It is a periodic snapshot of the session's cumulative usage and tracked list cost.

Because the snapshot is cumulative, each new event already includes what earlier ones reported. The dashboard should display the latest snapshot and overwrite the previous one instead of summing them. Because the event is periodic, the figure reflects the most recent snapshot and moves only when the next one arrives.